A growth lead at a software startup opens a report and finds that one channel earned a fractional share of credit for a trial, while another report assigns the trial differently. Someone also changed the attribution model last quarter. She wants the discrepancy explained without being told that a channel caused the trial. In GA4 Skills by Automations.app, an independent plugin for Google Analytics 4 (GA4) on the Claude marketplace, the ga4-attributed-credit-reconciliation skill is built for this. According to Automations.app, it compares GA4 event-scoped attribution outcomes with session/first-user acquisition and model changes, and it diagnoses fractional credits and reporting discrepancies without causal claims. That last limit matches her request.